**Reading a cache file's age on both Linux and macOS in a Claude Code status line**

A Bash status line script for Claude Code that caches git data must learn when its cache file last changed, and Linux and macOS use different `stat` options for that. Order matters when both are tried. Running the macOS variant first on a Linux machine emits a filesystem report on stdout and then fails; that report lands in the command substitution and ruins the subtraction. So the Linux `stat -c %Y` goes ahead of the macOS `stat -f %m`:

```bash
[ $(($(date +%s) - $(stat -c %Y "$CACHE_FILE" 2>/dev/null || stat -f %m "$CACHE_FILE" 2>/dev/null || echo 0))) -gt $CACHE_MAX_AGE ]
```